A freelance bookkeeper gets an inquiry from a company called Ridgeline and thinks the reply would feel warmer with a compliment about the firm, though she had never heard of it before today.

The speed-to-lead skill in Anthropic's Small Business plugin tells Claude not to invent familiarity with a prospect. Its gotchas file shows this line as the bad example:

```
I've been following Ridgeline for a while and love what you're building.
```

Claiming to have seen someone's work when nobody looked is the same tell as a template. In an instant reply it is worse, because the timing makes it obvious that nobody could have looked. Claude is instead told to reference only what the prospect actually wrote in the inquiry. The file's view is that the speed is the impressive part and does not need decoration.